**I've been doing investment research for years and rely on screeners. My understanding is that FactSet's Claude listing has just the one, for companies. Correct?**

Not quite: there are two. FactSet AI-Ready Data, the Claude marketplace listing that connects FactSet's financial data and analytics to Claude through AI-powered tools, includes both FactSet_CompanyScreener and FactSet_FundsScreener. It also names a separate tool, FactSet_FundsETF, so two of its tool names mention funds. All three appear among the 24 tools on the listing, and you get FactSet AI-Ready Data by using the listing's "Add to Claude" button.